**`ant beta:sessions connect`**

`ant beta:sessions connect` is a terminal command for answering confirmation requests interactively in Claude Managed Agents (beta). A confirmation request arises when a tool call's `evaluated_permission` is `ask`. The command displays the call that is waiting, and when you allow or deny it, the command sends the `user.tool_confirmation` event for you.

```bash
ant beta:sessions connect
```